**iam.serviceAccounts.getAccessToken for Claude Tag**

`iam.serviceAccounts.getAccessToken` is the Google Cloud permission needed when a Claude Tag federated agent access connection names a service account. The federated identity must hold a role on that service account that allows the permission, and `roles/iam.workloadIdentityUser` is one such role. Without the grant, the impersonation that follows the token exchange is refused and Claude reports `injection failed` with HTTP 502.